**Nothing to compare yet**

A comparison view needs two variants, and right after the unmodified Claude-powered app has been scored there is one. With only `baseline/` on disk, or before `_state.json` exists, the Summary tab auto-hides in the full viewer, leaving Evals and Transcripts. An early look is still possible at this stage of eval hill-climbing by running the report builder, full or lite, on the flow directory.